**Q: I've managed social campaigns for years. Is Postiz just for one-off posts, or can it take on larger structured campaigns with drafts and staggered timing?**

It handles both ends. The Postiz plugin for Claude Code supports simple single-post workflows, and it also supports advanced campaigns defined in JSON. Those JSON-based campaigns come with custom delays, draft mode, URL shortening, tags and batch operations. Draft mode and custom delays are the features that relate to your drafts and timing needs. The plugin's listing in the claude.com marketplace says this range makes Postiz "well-suited for automated social media management at scale", which is the listing's own assessment of the plugin.